**Q: Claude Desktop telemetry is off for us today, and we never configured that. We use a bootstrap server. It stays off under the admin console, I assume?**

It doesn't, because the defaults differ. With a bootstrap server, Claude Desktop has both essential and non-essential telemetry off by default. With the Enterprise Admin Console, both are on.

To preserve your current behavior, go to **Organization settings > Desktop 3P**, open the **Telemetry & updates** page, and turn on two switches: **Block essential telemetry** and **Block nonessential telemetry**. You need both to keep both kinds off. Do this with the rest of your migration settings, before users sign in.